The Code Review Plugin, kept at `plugins/code-review` in Anthropic's claude-plugins-official GitHub repository, automates the review of pull requests. It launches multiple specialized agents in parallel, and each agent audits the changes independently from a different perspective. The plugin then applies confidence-based scoring, which rates how likely each reported issue is to be real, and filters out false positives so that only high-quality, actionable feedback is posted.